Museum visitors ask an audio-guide chatbot, which runs on the Claude API, simple things such as who painted a canvas. The logs show it searching the collection database, the exhibition calendar and the artist archive for each of these one-line questions. Its prompt includes the phrase "be maximally thorough".

That phrase is a known cost driver. On representative benchmark evals, the instruction "be maximally thorough" added 39% to per-case cost, and the mechanism was tool calls that the task did not need. It belongs to the class of action-triggering instructions: short pieces of text that cause extra steps.

The fix to test is removing the phrase while changing nothing else in that round, then comparing cost and score on the museum's eval. The measured 39% is a guide to expectations, so the team should rely on its own re-measured figure.